**A script in the sandbox gets hold of the agent's key**

An agent that is tricked into running a script can put its key at risk in two ways: the script might transmit the key to an outside host, or it might use the key to read the orders of every customer. Both outcomes follow from sandbox code being able to use a credential. For deployments on the Claude Managed Agents beta, the matching defenses are to store credentials in vaults, use limited networking, and require approvals for risky actions.